Editors at a video-course company message an agent while it transcodes lecture recordings. Their complaints are that it goes silent during a slow command, and that one action waiting for sign-off seems to freeze everything else.

Async tools in Claude Managed Agents address both complaints, and turning them on is the general recommendation when configuring an agent. With async tools on, the agent keeps working while its tool calls run, and it answers messages during that time, so an editor can ask a question mid-transcode. An approval holds only its own call: a tool call awaiting a person's review does not hold up the others.

The trade-off is that async tools can add cost. They can be turned off, which the company's developer may choose if the added cost outweighs the responsiveness.